Statements that a skill's output makes can be checked, and problems noticed during execution can be passed along. The grader output of skill-creator, a plugin in Anthropic's anthropics/claude-plugins-official repository, has a place for each. Extracted statements are recorded with `claim`, `type` (for example "factual"), `verified` and `evidence`, and together form the `claims` list. Issues the executor flagged, grouped in the lists `uncertainties`, `needs_review` and `workarounds`, make up the `user_notes_summary` object of `grading.json`.